Direct Anthropic accounts cover the first-party Claude API and claude.ai plans. Anthropic bills them, and they are managed in the Claude Console and at claude.ai. They are a separate product from Claude Platform on AWS, which is the Claude API platform billed through AWS Marketplace and managed in the Claude Console and the AWS Console.